# Migration Note: Moving a Claude Managed Agents Event Client from `httpx` to the Python SDK

A team that reads session events from Claude Managed Agents with hand-written `httpx` or `requests` calls should move to the Anthropic Python SDK, which is the recommended way to receive them. The event operations live in the SDK's beta namespace, under `client.beta.sessions.events`.

**Map each old HTTP call to a method.**

| What the old code did | SDK method |
|---|---|
| Posted a tool result or a confirmation | `.send(...)` |
| Fetched events on a timer | `.list(...)` |
| Held a connection open for live events | `.stream(...)`, used in a `with` block |

**Replace the poller.** The object that `.list` returns carries its events in the `.data` attribute:

```python
events = client.beta.sessions.events.list(
    session_id=session.id,
)
for event in events.data:
    print(f"{event.type}: {event.id}")
```

Here `client` is an `anthropic.Anthropic()` instance and `session` is an existing session. Each printed line shows one event's type and ID.

**Audit the timeouts in any raw code that stays.** Suppose one script keeps its hand-rolled loop for now and relies on `httpx.Timeout(120)` to give up after two minutes. That setting is a read timeout applied per chunk, and its clock restarts with every byte received. The same is true of `timeout=(5, 60)` in `requests`. Neither limits the total duration of the call, so a response that trickles in slowly can block forever.

Two techniques give a hard wall-clock deadline. One is to record `time.monotonic()` at the loop level and exit explicitly once the limit has passed. The other is to wrap the work in `asyncio.wait_for()`.